The Claude Tag skills repository is a git repository holding an organization's skills, the instructions that teach Claude a specific tool or process. It is the home for reusable knowledge. Three kinds of content fit there: how to call a specific API correctly, a runbook that any team would reuse, and tool-specific gotchas such as auth headers, pagination and rate limits. Details that matter to only one channel go in channel memory instead.